**Keeping the benefit of trial files without the clutter**

There is a trade-off in agentic coding with current Claude models, including Claude 4.6 and later and Claude Haiku 4.5: files made for trying things out can lead to better results, yet they may still be around once the job is finished. An instruction to delete temporary files, scripts and helper files at the end of the task reduces what is left behind while Claude still iterates freely along the way. This practice of working through throwaway files, Python scripts above all, is described as using a "temporary scratchpad."